**Review comments on a batch migration proposal**

The proposal moves three Claude workloads to the Message Batches API, which processes Messages requests asynchronously through `/v1/messages/batches`. Its summary reads:

```
1. Move article summaries (Messages API, claude-haiku-5-5) to batches.
2. Move our Managed Agents workflow to batches.
3. Prompt caching: drop it, incompatible with batches.
4. Platform: must leave Claude Platform on AWS to use batches.
5. Data handling notes: record batches as ZDR and HIPAA eligible.
```

**Line 1: approved.** Summaries are Messages requests that can wait, and Claude Haiku 5.5 is covered because every Claude model supports batch processing.

**Line 2: remove.** Managed Agents has no batch processing. Only Messages API requests go into a message batch.

**Line 3: reverse.** Prompt caching works with batches. The summary requests open with identical instructions, and caching a prefix that requests in a batch have in common reduces both cost and latency. Add a note that hits are best-effort, as batch requests may be processed concurrently and in any order.

**Line 4: remove.** Claude Platform on AWS offers batch processing for Messages requests, as do the Claude API and Claude Models on Google Cloud (Anthropic managed). No platform move is required.

**Line 5: correct both claims.** The batches endpoint is not eligible for zero data retention (ZDR), since asynchronous work has to be stored and retention runs up to 29 days. It is not HIPAA eligible either. The notes should say "not eligible" for each.